Customer-managed keys, Anthropic Human Review, and Access Transparency each come with a delay to plan for when rolling out Enterprise Frontier Safeguards (EFS, in beta). A customer-managed key, your own encryption key, can need up to a day to take effect on a workspace already serving traffic. A change to Human Review, which lets a small Anthropic team see monitoring findings, applies in up to 2 hours. Access Transparency, the record of Anthropic personnel accessing your data, starts recording within 2 hours of turning on.